One support agent at a software company is moving to marketing, and the junior admin must take only that person out of the team's supervision group. Picking the wrong call matters here, because the Zoom Phone API has two similar DELETE operations for monitoring group members. The Zoom plugin in Anthropic's knowledge-work-plugins repository lists them as follows:

```
DELETE /phone/monitoring_groups/{monitoringGroupId}/monitor_members/{memberExtensionId}   removeMember
DELETE /phone/monitoring_groups/{monitoringGroupId}/monitor_members                       removeMembers
```

The admin needs `removeMember`, singular. It removes one member, identified by extension ID in the final `{memberExtensionId}` segment. Leaving that segment off turns the request into `removeMembers`, plural, which removes all monitors or monitored members from the monitoring group. So the admin finds the departing agent's extension ID and appends it to the path under `https://api.zoom.us/v2`.